# How to locate the earlier and current Claude for M365 stores on Windows

These steps prepare an IT administrator to restore chat history and skills after a Microsoft 365 update opens the add-in on empty storage. Run them on the affected PC, in PowerShell, signed in as the user.

**1. Back up.** Close all Office apps, Outlook included. Run the export script for saving a user's data before a device rebuild, writing to a folder outside the Office folder. Choose a new folder each run, because the script replaces an earlier export, and treat it as a secret.

**2. List the stores.**

```powershell
Get-ChildItem -Recurse -Depth 8 -Directory -Force "$env:LOCALAPPDATA\Microsoft\Office\16.0\Wef\webview2" |
  Where-Object Name -like 'https_pivot.claude.ai_0*'
```

An older-format store is two folders, ending in `.indexeddb.leveldb` and `.indexeddb.blob` (attachments). A newer-format store is a single folder named exactly `https_pivot.claude.ai_0` within an `IndexedDB` folder.

**3. Copy everything listed.** The script handles only the older format and can skip a store it doesn't recognize. Before any Office app opens, copy each listed folder into the output folder, with one new subfolder per `IndexedDB` folder, and record where each came from.

**4. Pick the earlier store.** Among the `.indexeddb.leveldb` folders and those named exactly `https_pivot.claude.ai_0`, it is the one last written just before the history disappeared. If that one is named exactly `https_pivot.claude.ai_0`, stop: this procedure cannot restore it.

**5. Find the folder in use.** Open only the affected app and the Claude pane, send a test message, leave the pane open, and run:

```powershell
Get-CimInstance Win32_Process -Filter "Name='msedgewebview2.exe'" |
  Select-Object -ExpandProperty CommandLine |
  Select-String -SimpleMatch 'Wef\webview2'
```

Read the `--user-data-dir` value. The current store sits in `Default\IndexedDB` under that path.